**Same model as both agent and advisor in Claude Managed Agents: allowed? And what breaks if a pairing is wrong?**

Models of equal capability can pair, provided the advisor meets a minimum capability level. The rule in Managed Agents (beta) is that the agent's own model must not be more capable than the advisor, the model its primary thread consults for guidance. Valid pairings follow the advisor tool's model compatibility table; a `claude-sonnet-5` agent with a `claude-opus-5-6` advisor is one example.

An invalid pairing gets a 400 validation error when you save the agent, and again when a session is created. The platform also checks when each consultation starts. If the pairing is no longer valid at that point, only that consultation fails and the session continues. Amazon Bedrock doesn't offer advisor models.